**Backing up self-hosted Claude Managed Agents on Docker Compose: do I fill in the Postgres variables?**

*Hi! I'm upgrading our Compose stack, and the backup command has `$POSTGRES_USER` and `$POSTGRES_DB` in it. Should I swap in our real values? And which folder do I run it from, old or new?*

Keep both variables exactly as written. The only placeholder to change is `<old-version>`, which becomes the number of the release you're upgrading from. Run everything in the old Compose directory:

```bash
set -o pipefail
docker compose exec -T postgres sh -c 'pg_dump -U "$POSTGRES_USER" -d "$POSTGRES_DB" -Fc' \
  | age -r "$(cat cma-backup.agepub)" -o cma_server-<old-version>.dump.age
```

The stack's database must still be running, so stop the sandboxes beforehand but leave the database up. The file `cma-backup.agepub`, the public key for the `age` encryption tool, needs to be in that current directory.